**Q: Issuer URL is a required field when adding an authorization server in Claude Tag, right? I assumed I couldn't finish the form without one.**

No, you can leave it blank. In a Claude Tag authorization server connection, Claude presents a short-lived identity token to an OAuth 2.0 server you run and gets one of your access tokens back. The **Issuer URL** field affects the audience: when it's empty, the token endpoint itself is used as the audience.

If you do fill it in, two conditions apply. The value must be an HTTPS URL, and it must be on the same host as the token endpoint, so an endpoint on `auth.example.com` needs an issuer URL on `auth.example.com` too. A value that breaks either rule is refused when you try to connect.